**Letting an agent verify freely while keeping the test folder lean**

Checking work and committing tests are separate activities. An agent can run quick checks and scratch scripts, then discard them. Permanent tests are warranted only if the task calls for them or the repo has a habit of testing such changes, and then at the scale of adjacent test files, about one focused test for each stated behavior. These rules come from the scope prompt Anthropic suggests for Claude Fable 5.1, which says of verification:

```text
Verify your work however you like; scratch scripts and quick checks need not be kept.
```